**Q: Planning a migration: our org has Legacy ZDR, and I expect EFS to unlock batches once review is off. Anything wrong with that plan?**

The unlock won't happen. On Claude Platform, an organization with a Legacy Zero Data Retention (ZDR) arrangement can't use the Batch API in a workspace where Anthropic Human Review is off, and that exception includes workspaces that have moved to Enterprise Frontier Safeguards (EFS). Since EFS workspaces always have the review off, the migrated workspace stays under the restriction.

Build one of two alternatives into the plan. You can send those requests through the Messages API instead, or you can submit the batches from a different workspace that has Anthropic Human Review on.